RAG, or retrieval augmented generation, follows a fixed order of steps each time a query arrives. First, information relevant to the input prompt is retrieved from an external knowledge base or set of documents. Next, that information goes into the language model's context window, the text it can reference while writing, together with the original query. Finally, the model uses what was retrieved to guide its output. The technique joins information retrieval with generation and is not unique to Claude.